After every demo, a solutions consultant named Farid types roughly the same paragraph to Claude explaining how he wants his notes written up. He wonders whether the instructions could be stored once and called up by a short name.

That is what a skill is in Claude: a saved set of instructions for one task. The Sales plugin supplies ready-made skills for call prep, call summaries, pipeline reviews, and forecasts. Once Farid has added the plugin, he can use its skills in any chat by typing `/` followed by the skill's name. For his demo notes, he types:

```
/call-summary
```

That skill turns a call transcript or call notes into a customer follow-up email draft, an internal chat summary, and proposed CRM updates. Before a meeting he types `/call-prep` in the same way.